**Forgot the key, or not allowed to do this?**

A script that calls Claude Managed Agents (beta) with no API key, or with a mistyped and therefore invalid one, receives status 401, and the inner error type in the JSON body is `authentication_error`. A script whose key simply has no permission for the requested operation sees another response. That refusal arrives with status 403 and is named `permission_error`.